**How programmatic tool calling executes a script**

Programmatic tool calling in the Claude API runs a script written by Claude inside the code execution container. Each time the script invokes a tool, the container pauses and the call executes. The result goes back to the running code and does not enter Claude's context. From there the script handles the result with normal control flow, like any other program. Only the final output of the script returns to Claude.